Deleting a thread on a project's page in Claude Desktop on third-party (3P) preserves the thread's output in version 20.3155.0 or later. A thread is a project task that Claude started from the project chat. Before removing it, the app copies the files that Claude made in that thread into the project's folder, and they remain there. When the app can't keep the files, it warns the user before the deletion that the files will be deleted as well.